**A JSON reply that breaks off in the middle**

When a repair ticket from the Claude API ends partway through its `summary` string, Claude may have run out of room. Each request sets a ceiling that covers Claude's thinking as well as its writing, and a structured outputs reply that hits the ceiling is left incomplete. The fix is to retry with a larger ceiling rather than parse the fragment. That ceiling is the `max_tokens` parameter, and the response flags the event by setting `stop_reason` to `max_tokens`.